`$ARGUMENTS` is a placeholder for the `prompt` field of Claude Code prompt hooks and agent hooks. It stands for the hook input JSON, the context that Claude Code supplies about the event that fired. Placing `$ARGUMENTS` in the prompt text puts that JSON into what the model receives. A backslash escapes text that should stay literal, so a prompt containing `\$1.00` renders as `$1.00`.